**If one of our members contests a ban on our organization, does that show up anywhere I can query?**

It does. The compliance activity feed, `GET /v1/compliance/activities`, has the activity type `org_ban_appeal_submitted`, returned as an `OrgBanAppealSubmitted` object. It records that a member asked Anthropic to review a ban on the organization.

The object has an `actor`, plus the optional fields `type`, `id`, `created_at`, `organization_id` and `organization_uuid`. To list only these records, pass the type in the `activity_types[]` query parameter, which cannot be combined with `exclude_activity_types[]`:

```
GET /v1/compliance/activities?activity_types[]=org_ban_appeal_submitted
```